**Where `ConnectTimeout` goes for Claude Desktop SSH**

`ConnectTimeout` belongs in the remote machine's `Host` entry in `~/.ssh/config` on your computer, and increasing it is the fix for Claude Desktop SSH connections that time out. If the connection's **SSH host** field contains `user@hostname`, name the entry `Host hostname`. Keep it above any `Host *` entry that also sets `ConnectTimeout`, because `ssh` uses the first value that it finds for a host. After editing the file, quit and reopen Desktop.